On a whiteboard at a ski-pass company, two developers argue over the order of steps in the small service that will receive Anthropic's notices about a failing encryption key. One wants to update the status page first and reply afterward.

These notices come from organization webhooks, a beta feature of the Claude API, and a handler for them works in this order:

1. Check the signature against the endpoint's signing secret, using any Standard Webhooks library. Until it passes, the event isn't trusted.
2. Reply with any `2xx` status inside 5 seconds. A different status, or no reply, is a failed attempt.
3. Compare the event `id` with those already seen, since Anthropic might deliver one event more than once.
4. Leave slow jobs, such as the status page update, until after the response has gone out.